**Question:** Hi all! Our runner gives each failed case in our Claude eval another full go, and right now the newest grade simply overwrites the old one. Nobody chose that, it's just how the code turned out. Does it matter?

**Answer:** It matters, and it should be a decision. A runner that re-runs whole failed cases needs an explicit rule for which attempt's grade lands in the results. The default is strict: a case that passed only on retry counts as a fail. Your overwrite behavior does the opposite whenever the second go succeeds.

Whichever grading rule you settle on, count the usage from every attempt, including the ones whose grade was discarded.